**I read that Claude API OpenTelemetry tracing isn't HIPAA eligible. Does that mean an organization under HIPAA terms with Anthropic can't export anything?**

The status is right, but that conclusion goes too far. OpenTelemetry API tracing on Claude Platform, where the Claude API sends spans to your observability platform, is not HIPAA eligible. HIPAA organizations can nonetheless export metadata.

One effect can show up on a destination, the OTLP endpoint configured to receive spans. If it's set to **Full content** yet its spans have no prompts or responses, a HIPAA or FERPA data-handling restriction with Anthropic might be the reason. HIPAA status is separate from zero data retention, for which API tracing is eligible, with restrictions for Covered Models.